When the network drops at a self-storage company, its backend comes back, checks the agent's most recent pause for outstanding requests, and finds none. A gate-code request from a new tenant goes unanswered anyway.

Two shortcuts fail when reconnecting to a Claude Managed Agents session with async tools (beta, header `managed-agents-2026-04-01`). Relying on the latest idle event misses calls, because a call can wait on the client while its thread is `running`, and that event might not list it. Resuming from the last event read misses events, because an event can become readable later than one that follows it. The backend should list the session's threads, then list each thread's events from the start, without skipping the calls in that history. The unanswered calls are then picked out of the full record.